**We got a 503 `registration_pending` error while working with a plugin in the Claude API. Did our version get lost?**

It wasn't lost. In the organization Plugins resource, `registration_pending` (HTTP status 503) means that the Plugin version was stored but is not yet usable in claude.ai. The `details` object, `RegistrationPendingErrorDetails`, identifies what was stored through two string fields:

```
error_code: "registration_pending"
plugin_id: string
plugin_version_id: string
```

`plugin_id` names the Plugin, and `plugin_version_id` names the stored version. Despite the 503, this response does not say that nothing was saved; it reports a version that exists in storage and isn't usable in claude.ai for now.